**Q: I'm new to product work and just learned the "As a [user type], I want [capability] so that [benefit]" format. What makes one of these stories actually good?**

The `write-spec` skill in Anthropic's product-management plugin names six qualities of a good user story. It is Independent, so it can be developed and delivered on its own. It is Negotiable: details can be discussed, and the story is not a contract. It is Valuable, delivering value to the user and not just to the team. It is Estimable, meaning the team can roughly estimate the effort. It is Small enough to be completed in one sprint or iteration. And it is Testable, with a clear way to verify that it works.